**If I overlap my Compliance API polling windows to catch stragglers, won't I store the same event twice?**

You'll fetch some activities twice, which is why you deduplicate on the activity `id` before storing. The repeat reads are intentional: in window polling of the Compliance API Activity Feed, an activity indexed after its window closed never shows up in a later, cleanly tiled window.

Two approaches recover these late-indexed activities. You can widen each new window so that it overlaps the previous one by a few minutes. Alternatively, leave the windows tiled and run a periodic reconciliation pass that re-queries an older window. Both return records you may already hold, so deduplication on `id` belongs in either design.